Hannah, a technical writer, has rewritten her agent's instructions in a scratch note and now wants to see the effect. She asks a neighbour whether she has to modify the launcher or wire something up first.

She doesn't. In the breakouts of Anthropic's Agent SDK workshop (`anthropics/agent-sdk-workshop`), where participants build an agent from pre-built tools and sub-agents, the working loop has two moves. First, edit the breakout's `config.py`, which is where the component picks and the system prompt live. Second, run this command, with the breakout's name in place of the placeholder:

```
./workshop breakout <name>
```

Hannah pastes her new prompt into `config.py`, runs the command, reads the result and edits again. The entry point, `run.py`, stays as it is, because participants are told not to touch it.